Giving the ecosystem a universal way to connect tools to AI was Anthropic's stated reason for open sourcing the Model Context Protocol, known as MCP. A second goal followed, according to Anthropic's January 26, 2026 announcement of interactive connectors in Claude: developers should be able to build interactive UI on top of the protocol, wherever their users are. The extension serving that goal is MCP Apps.